Narrowing the sites an agent can fetch leaves a second route to the network untouched on Claude Managed Agents (beta). Shell commands are not subject to the domain list configured on `web_fetch`, so an agent with a tight `allowed_domains` list can still send requests through the `bash` tool to whatever hosts its environment permits. Closing that route takes an environment-level control: set `networking.type` to `limited` and list only the necessary hosts in `allowed_hosts`.